The prompt in the Python request below to `claude-opus-5-6` is brief: "Extract invoice data from:" followed by the invoice text. It lists no field names, because the schema that travels with the request defines them, here through the `Invoice` class. Sending a schema for the response to follow is the Claude Platform feature named structured outputs.

```python
import anthropic
from pydantic import BaseModel


class Invoice(BaseModel):
    customer_name: str
    total_amount: float


client = anthropic.Anthropic()

response = client.messages.parse(
    model="claude-opus-5-6",
    max_tokens=4096,
    output_format=Invoice,
    messages=[
        {
            "role": "user",
            "content": "Extract invoice data from: Customer: Acme Corp, Total: $500.00",
        }
    ],
)
```